**Which event types are allowed to start a scheduled run?**

*New here. I read that Claude Managed Agents deployments accept `system.message`, so could that be my only starting event?*

It can be included, but it isn't enough alone. On a scheduled deployment (beta, header `managed-agents-2026-04-01`), `initial_events` is the list of events that kick off each run, and it must contain at least one starting event: a `user.message` or a `user.define_outcome`. A minimal valid list in Python:

```python
initial_events=[
    {
        "type": "user.message",
        "content": [{"type": "text", "text": "Run the weekly compliance scan."}],
    },
]
```

You read correctly about `system.message`. A deployment's `initial_events` accepts it, which differs from sessions, since a session's `initial_events` does not.